Nonstandard keywords are schema keywords that aren't part of JSON Schema, with OpenAPI's `nullable` as one example. In structured outputs schemas, Claude 5.5 and earlier models, including Claude Mythos Preview, accept most of them. Developers shouldn't rely on that acceptance, because models later than Claude 5.5 return an error for such keywords.